**Am I right that math pages from the Claude lesson planner leave blank space for working, and only add lines when kids have to write an explanation?**

Yes. The `k12-lesson-plan-creation` skill keeps math work space open, because computing, drawing and partitioning need a blank surface. When a math question asks the student for a written explanation, it gets lines like any other writing task. Answers that go in table cells, on number lines or in graphs don't need lines either.

The broader rule is that writing room should be age-appropriate: the younger the writer, the more room. Students need lines when the answer is composed sentences, and the rule of thumb is that K–5 gets ruled lines.